A service about to launch with no alerts still needs deterministic detection, so a one-off request to Claude replaces any standing routine. Before or at launch, the team asks for conservative rules, ready to paste into its alerting tool, with thresholds taken from the closest existing service's mined values plus standard defaults. Installation is done by a human. Tuning starts with the first real incident, driven by the alert-coverage report and by triage asking "would a rule have caught this earlier?" Anthropic's oncall-kit describes this approach in `routines.md` under the heading "Starter alerts, not a bridge".